**Fitting a long team style guide into Claude Tag**

A style guide that Claude should read in every session of a Slack channel has to fit within 8,192 characters. White space at the start and end doesn't count toward that limit, because it is trimmed first. To remove the guide later, send blank text, which clears it. The field for all of this is `instructions` (`Instructions` in C# and Go) in the beta Claude Tag API, which only Claude Enterprise organizations can use. Despite the similar name, a Bundle's Instructions in claude.ai are a separate thing.